Each scan run by Skill content scanning looks for signs of malicious behavior in a custom Skill. The feature is for Claude Enterprise organizations and covers Skills in claude.ai and Claude Cowork. The signs include hidden code execution, transfer of your data to an outside service, and instructions that tamper with Claude's safeguards. Organizations that have scanning available should turn it on, treating it as a complement to the manual review checklist and not as a replacement.